**Architecture memo: will risk detection survive our planned changes?**

We run self-hosted Claude Managed Agents and rely on risk detection, the feature that reviews agent sessions and flags risky ones. Several infrastructure proposals are open, and this memo records the effect of each.

| Proposal | Effect on risk detection |
| --- | --- |
| Stay on the Claude API, or move to Amazon Bedrock | Both are supported inference providers. |
| Move to Claude Models on Google Cloud (Google managed) | Supported. We must allow `publishers/anthropic/models/claude-haiku-5-5:structured_outputs` in the `constraints/vertexai.allowedPartnerModelFeatures` organization policy. |
| Move to Microsoft Foundry | Supported. If the deployment's name isn't the same as the model ID, we must map the model ID. |
| Set `inference.provider` to `gateway` | The **Risk detection** page is still displayed, but every check fails immediately. |
| Use our own authorization service | Not available. |
| Set up the server for several tenants | Not available. |
| Reject calls that have no workspace | Not available. |

Two rows deserve extra care.

The gateway row is easy to misjudge. Seeing the page proves nothing about whether checks succeed, so the page alone can't serve as an acceptance test.

The multi-tenant row interacts with `risk_detection.serve` (environment variable `CMA_RISK_DETECTION__SERVE`). Left unset, this setting is on if the server can run risk detection, and `false` turns the feature off. An explicit `serve: true` is stricter: a server set up for several tenants won't start with it. The same explicit value also prevents startup when `retention_age` is under `672h`, or when a `mail` section has only one of `mail.username` and the password. If the multi-tenant proposal is approved, any `serve: true` line has to be removed or changed to `false` in the same change.